**Worked example: a cURL session that stops with a 401**

An administrator is setting up customer-owned storage on Google Cloud Storage by hand, with cURL against the Admin API. The feature belongs to Enterprise Frontier Safeguards (EFS), which is in beta, and it places a workspace's Sealed Safety Data in a bucket that the customer owns.

**Step 1: get the credential.** She obtains an access token with the `org:admin` scope from an account that has the admin role, and stores it in `ANTHROPIC_AUTH_TOKEN`. Switching to the `ant` CLI or an SDK later wouldn't change which token she needs.

**Step 2: send the request.** Every raw HTTP request in this setup carries three headers. `$REQUEST_URL` below stands for the Admin API URL of the step she is on.

```bash
curl "$REQUEST_URL" \
  -H "authorization: Bearer $ANTHROPIC_AUTH_TOKEN" \
  -H "anthropic-version: 2026-10-21" \
  -H "anthropic-beta: efs-2026-10-01"
```

The two dates differ and are easy to swap. The version is `2026-10-21`, while the EFS beta value is `efs-2026-10-01`.

**Step 3: pause.** After registering the bucket, she leaves the terminal to create it with the Terraform file from the Claude Console.

**Step 4: the 401.** Back at the terminal, her next request returns a 401 error, although the command has the same three headers as before. The `org:admin` access token is short-lived, and the remedy for a 401 is a new token. She gets one, updates `ANTHROPIC_AUTH_TOKEN`, and repeats the request. The version and beta headers stay as they were.